# Cover Slide and Content Slide: Two Examples in ppt-template-creator Compared

Anthropic's `ppt-template-creator` skill, found in the financial-analysis plugin of the `anthropics/financial-services` repository, builds reusable skills from PowerPoint templates. The SKILL.md template it fills in carries two python-pptx examples, which locate placeholders (the text slots defined by a slide layout) in different ways.

| | Cover slide example | Content slide example |
|---|---|---|
| Layout | `[COVER_IDX]` | `[CONTENT_IDX]` |
| Title found by | placeholder `idx` | placeholder type, `ph_type == 1` |
| Second placeholder | subtitle, found by `idx` | body, found by `idx` |
| Text written | one string per placeholder | several level-0 headers mixed with level-1 bullets in one text frame |

The cover example adds a slide from the cover layout and matches both placeholders on `placeholder_format.idx`:

```python
slide = prs.slides.add_slide(prs.slide_layouts[[COVER_IDX]])
for shape in slide.shapes:
    if hasattr(shape, 'placeholder_format'):
        idx = shape.placeholder_format.idx
        if idx == [TITLE_IDX]:
            shape.text = "Company Name"
        elif idx == [SUBTITLE_IDX]:
            shape.text = "Presentation Title | Date"
```

Names in square brackets are not variables. They are blanks to be replaced with values from the analysis of the user's template.

The content example, whose wording is sample text only, finds its title the same way the template's general title-filling code does: it walks `slide.shapes`, checks `hasattr(shape, 'placeholder_format')`, and assigns `shape.text` where `placeholder_format.type` is 1, meaning TITLE.

```python
ph_type = shape.placeholder_format.type
idx = shape.placeholder_format.idx
if ph_type == 1:
    shape.text = "Executive Summary"
```

Both examples depend on `idx` for at least one placeholder. Those values are template-specific, which is why the skill requires every generated skill to document its placeholders by `idx`.